**Coming back from a long outage to find sessions gone**

Mireille, a freelance game developer, leaves `claude remote-control` running in a terminal on her desktop. A storm knocks out her internet for a long stretch. When the connection returns, the terminal shows:

```text
2 sessions ended while this machine was offline — the environment was cleaned up on the server and can't be resumed.
```

Claude Code prints this in the terminal running `claude remote-control` when the machine stayed offline long enough for the server to clean up the Remote Control environment that the machine was serving. The number at the start counts the sessions that ended, so Mireille lost two. Trying to reopen them is pointless, because sessions from a cleaned-up environment can't be resumed. Her next steps are to collect uncommitted work from any kept worktrees Claude Code lists and to start a new environment with the same command.